**Before stepping away from the loop**

A user who plans to leave `/claude-api hillclimb` running on a Claude-powered app should first be shown the precise eval runner command and asked to allow it for the session. Without that, a round can sit waiting for a permission answer. The user should also hear the cost of agreeing: whatever that command runs is executed under their standing approval. Narrow scope (one command only) and pinned dependencies (a lockfile, `npm ci`) matter because this allowlist entry is the security boundary of the loop.